Verification keeps failing for the developer of a wedding-venue inquiry responder, who picked a key that already existed in the company's Azure vault and tried to add it in Claude. The key carries no tags.

A customer-managed encryption key (CMEK) in Azure Key Vault needs an organization tag, and verification fails without it. The tag has the form `anthropic-org-<ORGANIZATION_UUID>=true`. The UUID is the Anthropic organization ID in lowercase, without the `org_` prefix. It appears on the Claude Console's Organization settings page and, in claude.ai, on the **Organization and access** page under **Organization settings**.

Tag an existing key of a supported type before using it:

```bash
az keyvault key set-attributes \
  --vault-name <your-vault-name> \
  --name <your-key-name> \
  --ops wrapKey unwrapKey \
  --tags anthropic-org-<ORGANIZATION_UUID>=true
```

This command limits the key to `wrapKey` and `unwrapKey` and replaces the current version's tags, so list any worth keeping in `--tags` as `name=value`.